The agent ID is an identifier that Claude receives when a Claude Code subagent completes, and Claude can use it to resume that subagent. The built-in Explore and Plan agents are an exception: they can finish without giving Claude an ID to resume them with. Work that you expect to continue later belongs with `general-purpose` or with a custom subagent that you define.